**Mixed-content blocking of MCP Apps in an `https` MCP Inspector**

An MCP Inspector page loaded over `https://` blocks the MCP Apps sandbox as mixed content, because the Inspector advertises that sandbox as `http://<bind host>:6275` by default. Behind TLS or a reverse proxy, the sandbox needs a public address on a hostname or port of its own; the Inspector refuses its own origin for this. Put an address such as `https://inspector-sandbox.example.com/sandbox` in `MCP_SANDBOX_FULL_ADDRESS`. If an app declares `_meta.ui.domain`, give it another distinct address, such as `https://inspector-apps.example.com`, in `MCP_APP_ORIGIN_FULL_ADDRESS`.